`/design-sync` was narrowed in Claude Code 2.1.349, released December 16, 2026, so that it published only to Design System artifacts. The same release removed three related commands: `/design-login`, `/design consent` and `/design revoke`. Both the narrowing and the removals had one reason, which was that standalone Claude Design had closed.